**Does a government office have to use a FedRAMP product, or can it use Claude Enterprise?**

It can use Claude Enterprise when the work doesn't require FedRAMP authorization. Anthropic describes Claude Enterprise as having enterprise-level security features that meet many standards of highly regulated industry, and says it is appropriate for government uses that don't require FedRAMP. FedRAMP is a certification for cloud services, and Anthropic's Claude for government page states that Claude Enterprise is not FedRAMP authorized today. Where FedRAMP is required, Anthropic's FedRAMP High product is Claude for Government, and Claude models are also available at FedRAMP High through Amazon Bedrock in AWS GovCloud and Google Vertex with Assured Workloads.